A spreadsheet cleanup agent on `claude-sonnet-5-6` occasionally shows users a status line saying that part of the response was interrupted. The developer wants to detect it and show a "Continue" button.

The line is a stand-in progress update (beta): a final `thinking` block that can appear when a response stops on `max_tokens`, `model_context_window_exceeded` or `stop_sequence` shortly after a tool call or result. Its text depends on the thinking `display` value:

- With `"updates"` or `"summarized"`, it is exactly `This part of the response was interrupted before it finished.`
- With `"titles"`, it is that same sentence followed by a newline.
- With `"omitted"`, it is empty.

An exact comparison works for the first two values. Under `"titles"`, the code must allow for the trailing newline. Under `"omitted"`, there is no text to match. The `"updates"` value needs the `thinking-display-updates-2026-08-18` beta.